S&P Global - Adaptive Retrieval is a Claude marketplace plugin that answers natural language queries with cited results from S&P Global data sources. Its listing names three kinds of work for which it calls the solution ideal: deep research, multi-step analysis and autonomous agent workflows. That assessment is the listing's own description of the product.